A new pipeline built from nothing, a ranked briefing on deals at the start of the day, and a forecast dashboard are three things that one Claude marketplace listing offers to people who use monday for CRM. The listing's own words are "Build a pipeline from scratch, start the day with a ranked deal briefing, spin up a forecast dashboard," and the plugin it describes is monday CRM.